Renovation estimates at a building contractor start from a pile of site photos and a very long specification document. The developer of the firm's estimating tool describes each photo by hand, trims the document to fit, and hopes the model might also draw a revised floor plan.

Claude Fable 5 (`claude-fable-5`) removes two of those chores. It accepts both text and images as input, so the photos can go in directly. Its context window holds 1M tokens, which leaves room for long specifications. The response can run up to 128K tokens, the limit on the synchronous Messages API. The floor-plan drawing is out of reach, since Claude Fable 5 produces text only. Claude Fable 5 is a legacy model, and the current Fable model, Claude Fable 5.2, has the same 1M context and 128K maximum output.